Every question in an eval for Claude can share the same instructions while one piece changes, such as "The animal is a snake." in one row and "The animal is a human." in another. Only those changing values need to be stored, because they are slotted into a fixed prompt template when the test runs. The Claude Cookbook recipe "Building evals", published March 3, 2024, says evals are often designed this way, with variable inputs filling the input column.